A release engineer merges a pull request on Friday afternoon. Some problems appear right after a deploy and others take a day or two to show, and he wants any trouble recorded where the change was reviewed.

The Firetiger plugin for Claude Code covers this with a deployment-tracking command:

```
/firetiger:monitor-deploy
```

It tracks a deployment by commenting `@firetiger` on the pull request. Firetiger's agent then monitors health over a window running from 10 minutes to 72 hours after the deploy, which for his Friday release reaches into Monday. When the agent finds issues, it reports them directly on the PR, so he and the reviewers see them next to the code change.